Three addresses are proposed in a furniture-rental team's chat for hosting the public keys that verify its agents' signed tokens: the agent server's own address, `https://example.com/keys`, and `https://agents.example.com`.

The team is choosing the issuer URL for agent identity in self-hosted Claude Managed Agents. That is the address where the keys are published and where receivers, the MCP servers or gateways that check tokens, fetch them.

The server's address is ruled out because the server doesn't serve the keys at the paths that receivers fetch. The second proposal fails because an issuer URL has no path, and it can't end in a trailing slash either. `https://agents.example.com` meets the rules: it uses `https://`, has nothing after the hostname, and can be served by a static web host. The team should also make sure that it's a hostname they can keep.